**Q: What permission mode does `claude -p` start in on a third-party provider if I never configured one? Same question for the Python Agent SDK.**

Auto mode. Claude Code 2.1.285 (September 29, 2026) changed `claude -p` sessions and Python Agent SDK sessions to start in auto mode when no permission mode is configured, as interactive sessions do. The change covered sessions on third-party providers and sessions with telemetry off.

The default can still be overridden with the `--permission-mode` flag:

```
claude -p "prompt" --permission-mode <mode>
```

If your automation runs under either condition and you don't want auto mode, configure a permission mode or pass that flag explicitly.